Members of a Claude Enterprise organization with Zero Data Retention (ZDR) for Claude Code will not see artifacts just because Anthropic made them available to such organizations. The feature starts switched off, and enabling it takes action by someone with the Owner role. The control for doing so sits under Organization settings > Artifacts.